A chat backend written in PHP may stream Claude's reply and still want the whole message afterward, for example to log why the response stopped and how many tokens it used. Gluing the streamed fragments (deltas) together in a string variable is not the recommended route. Anthropic's PHP SDK supplies a helper that receives each event and builds the complete message, with usage, stop reason and parsed tool input. One caution applies to tool calls: malformed JSON input yields empty input, which needs validating before the tool runs. The helper is `MessageAccumulator`, imported with this line:

```php
use Anthropic\Lib\Streaming\MessageAccumulator;
```